**Three Voices From Money Forward on Claude Code**

Anthropic's case study of Money Forward, one of Japan's largest cloud-based financial software companies, quotes three people, each describing a different kind of use.

**Aaron Li, Staff Engineer, on onboarding.** "Claude Code's agentic capability transformed onboarding from frustration to enjoyment," Li said. By Li's account, a process that took a week now takes a day, and established team members are spared countless hours of being pulled off other work to help someone get an environment running.

**Tamai Ayumi, Staff Software Engineer, on working solo.** Tamai built the Money Forward Cloud MCP Server without other engineers: "I built Money Forward's entire MCP Server in three months using Claude Code. It implemented my plans and reviewed code—essentially acting as my only colleague on the project."

**Tran Ba Vinh Son, Group Company CTO and Manager of MEPAR, on strategy.** MEPAR stands for Money Forward Engineering Productivity AI Research. Son called speed "our core value and moat" and treated developer productivity as a business strategy for that reason. Son's stated vision is "an AI-assisted development model where Claude is an integral teammate across planning, implementation, testing, and operations."

On the operations side, Money Forward had already built two internal tools with Claude Code. Lumos, an AI agent, repairs Kubernetes issues automatically and submits a pull request within five minutes, while Sherlock searches logs and surfaces past cases to help investigate incidents. The company said it planned to extend Claude Code across the full software development lifecycle, from product discovery and test generation to SRE operations and multilingual code explanations for distributed teams in Japan, India and Vietnam.